To see what a Slack channel already set up for Claude Tag has stored before Terraform takes it over, import the channel and run a plan. This matters because the first apply clears any stored `enabled`, `instructions`, `model`, `environment_id` and `guest_policy` that `settings` leaves out. The Anthropic Terraform provider (public beta) accepts this syntax:

```shell
terraform import anthropic_beta_claude_tag_slack_channel.example_beta_claude_tag_slack_channel '<id>'
```

Here `<id>` stands in as a placeholder, `example_beta_claude_tag_slack_channel` is an example resource name, and the resource type being imported is `anthropic_beta_claude_tag_slack_channel`.